**Do the Anthropic SDKs know about `tool_removal`, or am I stuck writing my own type definitions?**

The Claude SDKs already type both `tool_removal` and `tool_addition`, the blocks behind mid-conversation tool changes, and they do so on `client.beta.messages`. Make the call through that namespace with one of the feature's beta headers, `inline-tools-2026-09-15` or `mid-conversation-tool-changes-2026-07-01` (the only one on Bedrock Mantle and Vertex). In this Python example, `tools` declares `get_weather` and `history` holds the conversation so far:

```python
client.beta.messages.create(
    model="claude-opus-5-6", max_tokens=1024,
    betas=["inline-tools-2026-09-15"],
    tools=tools,
    messages=history + [{"role": "system", "content": [
        {"type": "tool_removal",
         "tool": {"type": "tool_reference", "name": "get_weather"}},
    ]}],
)
```

A removal must come last in `messages` or immediately before an assistant message. The feature is not available on Claude Sonnet 5.